`sslmode` is the parameter that database connection strings must use for TLS, in place of `ssl`, if an upgraded self-hosted Claude Managed Agents server is to start. A second parameter, `channel_binding=require`, depends on the login method. Delete it when the login uses a token or any other method besides a SCRAM password. Both rules apply whichever release you upgrade from, and each connection string in your database settings should be checked against them.